User profiles on the Claude API are not needed by every organization. The need depends on who the requests are for. The feature exists to distinguish the traffic of end customers, meaning customers who use Claude through the organization's product or platform. An organization whose own company is the only one using Claude can do without user profiles.